The `delete:compliance_user_data` scope governs removal of claude.ai chats, files, and projects through Anthropic's Compliance API, and it is held by a Compliance Access Key. It is a different scope from `read:compliance_user_data`, which retrieves that content. A call to a delete endpoint that exceeds the key's scopes returns a 403 whose message lists the scopes the key carries after `Got:` and the required scopes after `Needed:`.